Row Reference Tracking is the Python pattern that the datapack-builder skill, in the investment-banking plugin of Anthropic's financial-services repository, recommends for writing Excel formulas. Each row number is stored in a variable when its data is written, and formulas refer to those variables:

```python
revenue_row = row
write_data_row(ws, row, "Revenue", revenue_values)
row += 1

ebitda_row = row
write_data_row(ws, row, "EBITDA", ebitda_values)
row += 1

margin_row = row
for col in year_columns:
    cell = ws.cell(row=margin_row, column=col)
    cell.value = f"={get_column_letter(col)}{ebitda_row}/{get_column_letter(col)}{revenue_row}"
```

For complex models the skill recommends a `row_refs` dictionary that maps line item names to row numbers, used as in `f"=B{row_refs['ebitda']}/B{row_refs['revenue']}"`.